Token counts for a Claude Messages API call come back with the response: `input_tokens` and `output_tokens` sit inside the `usage` object. The reply itself is in `content`, an array of blocks such as `{"type": "text", "text": "Hello!"}`. The response's `type` is `"message"` and its `role` is `"assistant"`. It also has `id`, `model`, `stop_sequence` and `stop_reason`, which reads `max_tokens` if the token limit ended the output and can otherwise be a value such as `end_turn`.

```json
"usage": {
  "input_tokens": 12,
  "output_tokens": 6
}
```